**How changes are ordered and compared in the support-desk plan**

Every new variant in the support-desk as-tool plan of Anthropic's single-agent-loop-kit is measured against the most recent variant that was kept, and one that gets reverted holds on to its number but is passed over. Variant numbers follow the real sequence of work rather than the default order. That default puts merges ahead of folds and folds ahead of as-tool changes, ranking by traffic from highest down within each group. These rules govern the plan's one-line-per-change list, which it calls the worklist.